**Got "Only one of the two can be installed." from Claude Code. Fix?**

That sentence accompanies `"<plugin>" was not installed: it would share its folder with "<other>"` (or `would share its saved data with`) when the other plugin is already installed. The two plugin ids map to one folder on disk, so they can't both be present. Claude Code's message tells you how to remove the existing plugin: it names either the `claude plugin uninstall` command to run or the uninstall step in the `/plugin` panel. If you want the new plugin, carry out that uninstall and then run your install again. Until you do, the plugin that's already installed keeps its files.